During sprint planning at a sheet-music transcription startup, someone proposes letting static keys handle all Claude membership changes, "so nobody has to sign in." The tech lead asks whether convenience justifies it.

In a Claude Console organization, Admin API requests such as invitations and role changes are sensitive actions, normally sent with a short-lived `org:admin` access token. The exception, **Allow API keys to perform sensitive actions**, is meant for two cases. One is a tool that can't send an access token. The other is an automated job that has to manage admins, which a token from a federation rule can't do; a personal or service account key used for that job must be linked to an admin account.

Neither case describes this team, so tokens fit. With the exception on, a leaked key can perform sensitive actions too, and any team that enables it should turn it off once nothing needs it.